**My Inference hooks server wants to scan the actual bytes of uploads. What do I enable, and what should I watch for?**

Enable **Send file content**, part of file checks (beta) in Claude Enterprise Inference hooks. It's off by default and can be turned on only while **Check files** is on. It puts the whole file into the file frame, the verdict request sent to your AI security server, wherever the upload route is able to send it. The whole file may contain parts that the app never displays.

Request size is the thing to plan for. Use the switch only if your server needs the bytes and accepts request bodies up to 64 MiB. If it accepts less, reduce **Largest file size (MB)** until file frames fit.